**Which latency change to test first on the Claude API**

A developer with several ideas for speeding up a Claude API application needs an order for trying them. If the requirements or the latency profile already dictate one, that order wins. Otherwise, begin with changes meant to leave the model's abilities untouched, continue with those that alter what the model sees or writes, and finish with those that give up dollars, capability or answers to gain seconds. These groups are called request and display settings, loop and output changes, and tradeoffs, and they are the three risk-based kinds of latency lever.